On a Friday evening, an on-call analyst at a managed security provider spots requests to Claude from the team's approved workspace that nobody recognizes. Her first instinct is to dig into it quietly over the weekend and mention it at Monday's meeting once she knows more.

If the workspace operates under a grant from Anthropic's Cyber Verification Program, the program's Incident Reporting rule sets the clock. Suspected breaches or misuse involving the grant must be reported to Anthropic within 72 hours, and a security incident must be reported within 24 hours. The rule covers suspected cases, so she should not wait for proof. One of the reporting channels is the customer's Account team contact at Anthropic. Incident Reporting applies at every access level, including Defense Access, Red Team Access, and a grant held by an individual.